`quickdesign image generate --prompt … [--model] [--wait] [-o path]` starts an asynchronous image job in the QuickDesign CLI (`@quickdesign/cli`), with polling and saving to disk both optional:

```bash
quickdesign image generate \
  --prompt "studio photo of a silver bracelet on white background" \
  --model nano-banana-2 --wait -o ./bracelet.jpg
```

Five companion commands sit in the same group. `image status <requestId>` checks once, `image wait <requestId>` resumes polling on an earlier job and can download it, and `image result <requestId>` fetches a finished result. `image history` lists past jobs, and `image models` shows which image models are available.